# Planning Note: Token Counts and Context Use After Enabling Claude Async Tools

Anyone who estimates usage for an agent should know which parts of the async tools feature consume input tokens. With async tools in the Claude API, an application sends a *running result* (a first `tool_result` with `"status": "running"`) and delivers the outcome afterwards as a *late result*. The feature needs a model that supports async tools.

**The entry you write.** The wait tool, which lets Claude wait for a result, is declared in `tools`:

```json
{ "type": "wait_20261101", "name": "wait", "max_wait_seconds": 600 }
```

`type` and `name` always have these values. `max_wait_seconds` may be omitted. When present, it is a whole number from `1` to `86400` that sets the longest single wait in seconds. The API passes the value to Claude, and your application applies it. `cache_control` is optional here, just as on other tools.

**Text that counts as input.** The API attaches short text of its own to both running and late results, and that text is included in input tokens. For late results, budget one or two extra tokens per line of your output. A 500-line log sent late therefore gains 500 to 1,000 tokens from the per-line part.

**Text that doesn't count as input.** The presence of the wait tool might lead the API to put a short paragraph in the system prompt. It is excluded from input tokens, yet it occupies part of the context window.

**No code to write.** Your application neither produces nor parses any of this added text.

**One visible side effect.** The text added to results labels each async call with a short reference meant for Claude alone. It is different from the call's `id`. It may surface in responses or thinking, where your users can read it, and it is no evidence that a result is real.